**Q: If I move from human graders to Claude as the grader, don't I have to rebuild my whole eval dataset?**

No. In the Claude Cookbook recipe "Building evals" (March 3, 2024), model-based grading, where Claude scores the outputs, reuses the same open-ended eval and the same completions as the human-graded version. Each question has a "golden answer", written as instructions on what a correct answer must contain, and that text is passed to the Claude grader as the rubric.

One entry from the recipe's Python eval:

```python
{
    "question": "Who won the super bowl in 2024 and who did they beat?",
    "golden_answer": "A correct answer states that the Kansas City Chiefs defeated the San Francisco 49ers.",
}
```

A human grader would read that `golden_answer` as guidance. Claude receives the same string as its rubric, alongside the output being graded.